A small team at a logistics company wants to build an agent that investigates delayed shipments. They have sketched their own orchestration code over raw API calls and are debating which part of Claude Platform to build on before anyone commits to it.

For an agent, the default surface on Claude Platform is Claude Managed Agents. A surface here means the part of the platform that the application is built against, such as the Messages API or Managed Agents. Since the shipment investigator is an agent, the team starts from Managed Agents and moves away from it only for a specific reason.

A few conditions are worth checking first. Managed Agents is in beta, files must be uploaded or a GitHub repository mounted, and it may not be offered on the platform that the team uses.